**My plugin skill loads when I ask the question I designed it for. That's all the testing it needs, isn't it?**

No, triggering is only one of four testing checks. The validation checklist in the skill-development skill, which ships in Anthropic's plugin-dev toolkit for Claude Code, asks authors to confirm that:

- the skill triggers on expected user queries;
- its content is helpful for the intended tasks;
- no information is duplicated across files;
- references, the detailed documents in the references/ folder, load when needed.

To run these checks, install the plugin locally, ask questions that should trigger the skill, and verify that it loads correctly:

```bash
cc --plugin-dir /path/to/plugin
```